**Q: Could any Anthropic employee, say an engineer or an account manager, look through what the misuse checks flag in my Claude Platform workspace?**

No. The findings of automated safety monitoring, the systems that check prompts and responses for misuse, are reviewed by one group only: a small, specialized team of approved reviewers at Anthropic. That team does the work only while the workspace has Anthropic Human Review on. With the setting off, this review doesn't happen for the workspace.

If you want to know why Anthropic would look at content in the first place, read the Access Transparency reason codes, which describe the types of reasons. Each view also produces an `anthropic_access` event, provided that Access Transparency covers that access.